**Q: What do I fill in on the URL to download skill content from the Claude API?**

Two values, both strings. The beta Download Skill Version Content endpoint of the Claude API has this path:

```
GET /v1/skills/{skill_id}/versions/{version}/content
```

The first placeholder, `skill_id`, says which skill you mean. The second, `version`, says which version of that skill should have its content returned as a zip archive. Normally `version` is the version ID, although a request sent with the `skills-2025-10-02` beta header refers to versions by Unix epoch timestamp. Those are the only two path parameters this endpoint takes.